Someone struggling with a multi-step insurance application, someone who can't find account settings, and a first-time user who needs a guided tour: these are three illustrative cases for real-time shared browsing. In the settings case, the agent's pointer shows the navigation path with no screen sharing software required. In the tour case, the specialist begins the session and the customer enters through a PIN. All three scenarios come from the Zoom Cobrowse customer support guide in the Zoom plugin of anthropics/knowledge-work-plugins.